A developer inherits a travel-itinerary service whose older code calls Claude on Amazon Bedrock through `Converse`. A teammate's newer prototype uses the Messages API on Bedrock, and the developer cannot work out why the two are configured with different endpoint names.

Amazon Bedrock has two endpoints for Claude, with different APIs described for each:

| Endpoint | Offering | APIs |
| --- | --- | --- |
| `bedrock-runtime` | Claude on Amazon Bedrock | `InvokeModel`, `Converse` |
| `bedrock-mantle` | Claude in Amazon Bedrock | Messages API at `/anthropic/v1/messages` |

The inherited `Converse` code belongs with `bedrock-runtime`, as would any code using `InvokeModel`. The prototype follows Claude in Amazon Bedrock, so its target is `bedrock-mantle`, where requests have the Messages API shape of the Claude API. When looking up setup steps, the developer should check the endpoint name, since the two offerings' names differ by only one word.